A later date for a specific model, when Anthropic has given one to a Claude Platform vendor, sets the deadline for separating that model's traffic between the zero data retention (ZDR) workspace and the 30-day retention workspace. It applies where the vendor's customers apply to Anthropic directly for ZDR. To use that model with ZDR before the date, the vendor accepts the Platform Zero Data Retention terms. A vendor that also uses other models the terms cover separates their traffic before accepting.